A language-learning app routes its work between two Claude model families: Haiku grades short vocabulary answers and Sonnet reviews essays. Both results feed one progress screen that expects the same JSON fields, so the developer needs to confirm that a fixed response shape is available in both families.

Structured outputs provide that shape by making Claude's response follow a JSON schema sent with the request. Support covers these models:

- Sonnet: `claude-sonnet-5-6`, `claude-sonnet-5-5`, `claude-sonnet-5`, `claude-sonnet-4-6`
- Haiku: `claude-haiku-5-5`, `claude-haiku-4-5-20251001`

The app could pair `claude-haiku-5-5` for vocabulary with `claude-sonnet-5-6` for essays, since both appear in the list. With the Anthropic Python SDK, each path calls `client.messages.parse()` with its own `model` value and passes the shared Pydantic class as `output_format`. The parsed result comes from `response.parsed_output` in both cases.